**Q: "Everyone ships": what does that mean in the Claude Code startup guide?**

"Everyone ships" is the first principle in "The Claude Code guide for startups," dated August 20, 2026. The idea is that agentic coding lowers the barrier to entry, so the person who understands a problem can ship the first version of the fix. The guide says Claude Code lets people create functional features without being fluent in a coding language and without knowing how to use an IDE (integrated development environment). It notes two advantages for founders. Startups lack the headcount of larger competitors, so it is "all hands on deck," and non-technical team members also bring domain expertise.